**Worked example: a restaurant owner and Grab's Merchant AI Assistant**

Claude powers the conversational core of the Merchant AI Assistant from Grab, the Southeast Asian super-app. It processes merchant-specific data to tailor recommendations to each business. The Assistant is available around the clock, runs in Grab's 8 regional markets, and handles multiple regional languages. The restaurant below is hypothetical, and the capabilities are those listed in Anthropic's Grab case study.

1. **A gap in the listing.** Some of the restaurant's dishes have no picture. The Assistant detects the missing menu photos and walks the owner through adding them step-by-step.
2. **An unfamiliar feature.** The owner is unsure how part of the GrabMerchant app works. Operational support covers navigating the app and the platform's features.
3. **A competitor's promo.** A rival boosts sales through promos, and the Assistant advises the owner on effective promotional campaigns.
4. **The menu.** Drawing on local trends and competitor analysis, the Assistant suggests new menu items.
5. **The numbers.** The Assistant helps the owner analyze performance data and identify growth opportunities.

The case study argues that the effects reach past the single merchant. When merchants act on recommendations such as adding menu photos, launching targeted promotions, or optimizing their listings, consumers can find more engaging offers and more diverse options. Merchants who perform better lead to satisfied customers, and the study calls this a virtuous cycle that strengthens Grab's platform.